A timer sits on the desk of an engineer at a wedding-seating planner. Her workaround for any failed link is five minutes of waiting and another click, whatever the screen says.

In the Verification Portal, **Refresh** on a linked cloud account gives one of two messages when it doesn't link a Claude Platform organization, and her timer suits only one. “No Claude Platform organization was found for this account” is answered by clicking **Refresh** again in a few minutes, and that applies when the organization was created recently.

The other message is “The Claude Platform organization on this account is already managed under another Verification Portal profile”. It has no wait-and-retry remedy. She would instead sign in as an admin of that organization or contact Anthropic support at https://support.claude.com/en/articles/9015913-how-to-get-support.